**Q: Suppose I get my AWS KMS key policy wrong for a Workspace on Claude Platform on AWS. At what point would I find out?**

You would find out on the request that attaches the key. On Claude Platform on AWS, a customer-managed encryption key (CMEK) is validated against the Workspace when it is attached through the Workspace's `external_key_id` field, so a key-policy problem is reported as an error on that request. This behavior is described for the `external_key_id` attribute of the `anthropic_workspace` data source in the Anthropic Terraform provider. If your key policy uses the compartment condition, add the Workspace's `compartment_id` to it before attaching the key.